Building a financial model or a slide deck consumes more of a plan's limits than a quick request, because such jobs need extra model turns and background work. In Claude Duet, the proactive agent in research preview, a person starts one by describing the need in an ordinary message. Choosing the apps and sizing the effort are left to Claude Duet, which returns the output as an editable, reviewable file, for instance a dashboard or a research brief.